**Base64-encoded images in Claude API requests**

Base64 encoding was the way images were sent to Claude, as recorded in the evaluation set of the Claude Cookbook retrieval augmented generation guide. That guide was published on July 2, 2024, and its questions were written for Claude 3-era models. The encoded image was included as part of the API request. Four image formats were supported: JPEG, PNG, GIF and WebP.